Which key protects the search index for a chat or a project file on Claude Enterprise? If the item was added or updated after your organization's own key took effect, it is indexed under that key. An update counts just as an addition does, so a project file changed after that moment qualifies along with a brand-new one. This is how search behaves under customer-managed encryption keys (CMEK), where the key becomes effective up to a day after being added.